The SKILL.md of analyzing-financial-statements, a custom skill for Claude in Anthropic's claude-cookbooks repository, gives three example requests. The first is "Calculate key financial ratios for this company based on the attached financial statements". The second asks for a P/E (price-to-earnings) ratio: "What's the P/E ratio if the stock price is $50 and annual earnings are $2.50 per share?" The third is "Analyze the liquidity position using the balance sheet data".